Lars is adding a preferences screen to an app for estate agents. After an agent signs in with Zoom, the screen should show how that agent's calendar is configured and let the agent change one option at a time.

The settings group of the Zoom Calendar API provides three operations for this. The Calendar reference in the Zoom plugin for Claude, kept in the anthropics/knowledge-work-plugins repository, describes all three as acting on the calendar settings of the authenticated user:

```
GET   /calendars/users/{userIdentifier}/settings                Listsettings
GET   /calendars/users/{userIdentifier}/settings/{settingId}    Getsetting
PATCH /calendars/users/{userIdentifier}/settings/{settingId}    Patchsetting
```

To fill the screen, Lars calls `Listsettings`, which lists all of the user's calendar settings. Adding `settingId` to the path narrows the request to one specified setting: `Getsetting` reads it, and `Patchsetting` patches it when the agent saves a change.